The `Anthropic-Allowed-Tenant-Ids` header, which enforces tenant restrictions in Claude for Government, has to be handled in two steps by the agency's network appliance. Both steps apply on every request to the agency's Claude for Government domains:

1. Remove any `Anthropic-Allowed-Tenant-Ids` header that arrived from the client.
2. Set a single `Anthropic-Allowed-Tenant-Ids` header to the allowlist value.

The removal must come before the appliance sets its own header.